A warning on `rm -rf` commands in Claude Code needs only four frontmatter lines followed by a warning message:

```markdown
---
name: warn-dangerous-rm
enabled: true
event: bash
pattern: rm\s+-rf
---
```

Because `warn` applies by default, `action` is left out. This rule, saved as `.claude/hookify.dangerous-rm.local.md`, is the result of the example workflow for the `/hookify` command in Anthropic's hookify plugin. In that example the request is "/hookify Don't use rm -rf without asking me first", Claude asks whether to block or just warn, and the user's choice is "Just warn".